**IntelliSense question: I'm typing `client.` and looking for Managed Agents. Where should I look in the C# SDK?**

Look under `client.Beta`. Managed Agents is in beta, and the official Anthropic C# SDK supports it through these entry points on an `AnthropicClient`:

- `client.Beta.Agents`
- `client.Beta.Sessions`
- `client.Beta.Environments`

Those three aren't the complete set, since Managed Agents support also extends to related namespaces. They are separate from `client.Messages` and `client.Beta.Messages`, the paths used for the Messages API, so a .NET project can send ordinary messages and work with agents, sessions and environments from the same SDK.